Computer-use-specific safety classifiers on the Claude API include prompt-injection detection on screenshot content. According to the README of Anthropic's computer-use-best-practices demo (anthropics/claude-quickstarts), the API runs them only when the request declares the Anthropic-defined computer tool. A request that uses an explicit, developer-written schema is on the generic safety path. In that case the developer must rely on their own prompt-injection mitigations: the system prompt's instructions, isolation in a virtual machine, and their own monitoring.